The cold-start interview in Anthropic's `product-legal` plugin (claude-for-legal repository) offers two setup lengths. The quick setup takes 2 minutes and captures the user's role, the review framework level (formal gate vs. advisory) and the product/practice context (consumer, enterprise or both), with sensible defaults everywhere else. The full setup takes 15 minutes and adds five things: the risk calibration table (what blocks vs. what ships at the company), the escalation matrix, the review framework categories, the house memo format and the launch tracker integration.